**Q: We pointed Claude Desktop on 3P at our corporate proxy. That means nothing on the laptop can go around it, correct?**

Not correct. In Claude Desktop on 3P, a proxy setting is routing, not enforcement. It tells cooperating software where to send traffic, but no part of the proxy configuration stops a process on the device from connecting directly when the network permits it. On an open network, a misconfigured or unreachable PAC (proxy auto-configuration) script can also result in direct connections without any obvious sign.

If you need a guarantee that traffic leaves only through the proxy, enforce that in the network: block direct egress at your firewall or secure web gateway, and allow only the proxy.